**Changing effort from inside a running Claude Code session**

*I'm already in Claude Code and want the model to work harder, or maybe less hard. Do I have to quit and relaunch?*

No relaunch is needed. The `/effort` command changes the effort level in three ways:

```
/effort
/effort high
/effort auto
```

With no arguments it opens an interactive slider. Followed by a level name, it sets that level directly. With `auto`, it resets to the model's default. You can also adjust the effort slider inside `/model` by pressing the left and right arrow keys while selecting a model. Both routes apply to the current session and to future sessions. Max is the exception, since it stays session-only unless set through the `CLAUDE_CODE_EFFORT_LEVEL` environment variable.